The application's server handles the last step of a chat exchange with Claude on AWS Bedrock (Amazon Bedrock). It receives the assistant message, which is AWS Bedrock's reply containing the text that the model generated. The server then forwards that response to the user's browser, and the reply shows up in the chat interface where the user typed the question.